An airline crew-scheduling assistant in Java reaches Claude through Foundry. One deployment is configured with an explicit address and another with only a resource name, so the developer wrote a helper that tries to reconstruct the final destination for a health report.

`FoundryBackend` can report this directly. In the Claude API Java SDK release for API version `2026-10-21`, its `baseUrl()` method returns the URL that requests go to. When you set a base URL, that is the one returned; otherwise it is the URL built from the resource. The result ends in `/anthropic`.

```java
String destination = backend.baseUrl();
```

With `backend` as the app's `FoundryBackend`, this one call covers both deployments and the helper can go. Any remaining calls to `getBaseUrl()` on `FoundryBackend` must change too, because that method is removed in this release.